**We use Canto to organize brand assets. Is the company's AI push only internal, or is the product changing too?**

The product is changing as well, according to CEO Wain Kellum. In Anthropic's "Voice of the CEO" interview, he described Canto's internal move to Claude-based agents as the backdrop for a broader product shift. At the time, thousands of organizations used Canto's digital asset management software to get things done. Kellum said the company was moving toward software that customers simply tell what they want, with many tasks completed without anyone ever asking. He summed up the two efforts this way: "We're rebuilding how we operate and rewriting what we sell at the same time."